Rates and billing come from two places for risk detection in self-hosted Claude Managed Agents. Billing comes from the inference provider that the server uses, since it carries the Claude Haiku 5.5 call behind each session review. For what Claude Haiku 5.5 costs on the Claude API, the place to look is Model pricing.